**`setup.enabled` decides how the tunnel certificate gets renewed**

`setup.enabled` selects the provisioning mode of Anthropic's Helm chart for Claude Platform MCP tunnels (research preview), and that mode governs server certificate renewal. When it is true, the chart uses programmatic access, where the setup component authenticates through Workload Identity Federation, and a CronJob renews the certificate automatically. With `setup.enabled: false`, the chart deploys no CronJob, so the operator signs each new server certificate by hand. In both modes the operator stays responsible for monitoring expiry and confirming that renewal completed.